An error reported partway through a Claude Managed Agents session does not stop the PHP streaming loop; the loop reports it and keeps reading until a status event says to leave. The report has to tolerate gaps, since code should not assume the error object or its message is present. A nullsafe access with a fallback string handles both cases for the event type `session.error` on the SDK's beta event stream.

```php
foreach ($stream as $event) {
    if ($event->type === 'session.error') {
        echo 'Session error: ', $event->error?->message ?? 'unknown', "\n"; // no break
    }
    if ($event->type === 'session.status_idle' && $event->stopReason->type !== 'requires_action') {
        break;
    }
    if ($event->type === 'session.status_terminated') {
        break;
    }
}
```